A helper that adds a cache breakpoint to the first block of each message can break Claude API conversations with thinking, because a response that includes thinking starts with a `thinking` block. Have the helper choose a later block. Earlier thinking still enters the prompt cache, since it's cached together with the later block that holds the breakpoint. A breakpoint left on the thinking block yields the 400 error `messages.{i}.content.{j}.thinking.cache_control: Extra inputs are not permitted`.